**Design note: platform, model and retention constraints for Claude Managed Agents**

*Purpose.* This note records the conditions a team should confirm before building on Claude Managed Agents, where agents are stored configurations and sessions reference them by ID.

*Release status.* The feature is in beta, and its beta header is `managed-agents-2026-04-01`.

*Platforms.* Four platforms offer it, each in beta: the Claude API, Amazon Bedrock, Claude Platform on AWS, and Claude Models on Google Cloud (Anthropic managed). On Amazon Bedrock, some parts of agent setup work differently, so a design written for the Claude API should be rechecked before moving there.

*Data retention.* Managed Agents is not eligible for Zero Data Retention (ZDR). The one exception is self-hosted Managed Agents under Legacy ZDR. Sessions are stateful resources, and a session's transcript stays in place until it is deleted.

*Models.* The supported model IDs, grouped by family, are:

- Fable: `claude-fable-5-2`, `claude-fable-5-1`, `claude-fable-5`
- Mythos: `claude-mythos-5-2`, `claude-mythos-5-1`, `claude-mythos-5`, `claude-mythos-preview`
- Opus: `claude-opus-5-6`, `claude-opus-5-5`, `claude-opus-5`, `claude-opus-4-8`, `claude-opus-4-7`, `claude-opus-4-6`, `claude-opus-4-5-20251101`
- Sonnet: `claude-sonnet-5-6`, `claude-sonnet-5-5`, `claude-sonnet-5`, `claude-sonnet-4-6`
- Haiku: `claude-haiku-5-5`, `claude-haiku-4-5-20251001`

*How the model is specified.* Each agent requires a `model`. The short form is the ID as a string, such as `"claude-opus-5-6"`. The long form is an object, which is the place for additional settings:

```json
{"id": "claude-opus-5-6", "speed": "standard", "effort": "high", "inference_geo": "global"}
```